Cost, conversion, revenue, and ROI reports in Power BI can be checked against source exports and a metric contract so that the figures are reconciled. In the Claude marketplace, the plugin Power BI Skills - Automations.app lists a skill meant for that comparison across all four report types. That skill appears in the listing as `power-bi-metric-reconciliation`.